**Questions from administrators about Claude Code usage analytics**

*I'm an Admin on an Enterprise plan. Can I see the analytics for Claude Code?*
Yes. Enterprise plans make Claude Code usage analytics available to Owners, Primary Owners and Admins. This requires a Chat + Claude Code seat if the plan is usage-based, or a Premium seat if the plan is seat-based.

*Which roles have access on a Team plan?*
Team plans give access to Owners and Primary Owners.

*We use Claude Code through the API Console, and I have the Developer role. Am I included?*
You are. In the API Console (Claude Console), the Admin, Billing and Developer roles have access. Log in at platform.claude.com and go to the Claude Code page, platform.claude.com/claude-code.

*Can I get per-person numbers into a spreadsheet?*
The Usage tab pairs every member's email address with their total accepted lines of code for the current month. Its "Export" button produces a CSV file with those email addresses and line totals, and you can also search for a specific user.

*Why do I see "GitHub app required. Install the GitHub app to view analytics"?*
That message belongs to contribution metrics, a public beta for Team and Enterprise organizations on GitHub Cloud that compares code shipped with and without Claude Code. Console users and organizations with zero data retention (ZDR) enabled for Claude Code don't have it. The message means that the Claude GitHub App isn't installed yet. When the app is authenticated and data is still absent, verify that it is installed and that your team has begun using Claude Code.